`CLAUDE.md` in Anthropic's `anthropic-sdk-rust` repository notes that much of the hand-written logic exists more than once, for example once for each way to send the same request. A fix to one copy therefore goes to the others in the same PR, and sharing the logic through an internal helper beats keeping copies in step. The guide adds that something presented as immutable can't be changed by the caller, so no reference that allows it is handed out, and that a helper making requests hangs off the resource it belongs to.